AWS STS contributes two actions to the permissions for setting up Enterprise Frontier Safeguards (beta) on Claude Platform on AWS: `sts:GetWebIdentityToken` and `sts:TagGetWebIdentityToken`. The IAM principal you sign in with needs the pair, not just one. `AnthropicFullAccess` already includes them. Anyone who replaces that policy with their own has to grant both, next to the `aws-external-anthropic` actions.